**Four situations in long-running Messages API work**

An agent deep into a long conversation can get its first token sooner by sending Claude only new messages, which message threads make possible. A long response that stopped partway can be continued with a resumption token through Resumable Messages. Output that should be displayed while still being generated arrives as server-sent events with message streaming. A stream that finishes with `stop_reason` set to `"refusal"` was halted by streaming classifiers over a possible policy violation, a case known as a streaming refusal.